**Q: "Summary Indexed Documents": what is it, and when is it worth using?**

Summary Indexed Documents is an approach to Retrieval-Augmented Generation (RAG) described in the Claude Cookbook guide "Summarization with Claude." It operates at the document level, and the guide says it excels in two situations: when the documents are large, and when precise information retrieval is crucial.

Three techniques are combined. Document summarization produces a concise summary of each document in the corpus. Relevance scoring has a model judge how well each summary matches the query. Reranking, which is optional, refines and compresses the top results. Together these steps retrieve the relevant information and present it to a language model, which then answers the query. The guide demonstrates the method in Python on a set of sublease agreements.